**A colleague keeps saying "A, B and C" when discussing our Claude prompt caching bill. What are those?**

They are the three token positions that the Claude API determines when one request mixes 1-hour and 5-minute cache lifetimes (TTLs):

- `A` is the token count at the last cache hit, or 0 with no hits.
- `B` is the token count at the last 1-hour `cache_control` block after `A`, or equal to `A` if there is none.
- `C` is the token count at the last `cache_control` block.

You pay cache reads for `A` tokens, 1-hour cache writes for `B - A`, and 5-minute cache writes for `C - B`. One exception affects `A`: a hit on an entry that was cached with a 5-minute TTL is not counted if a 1-hour `cache_control` block after it misses.